# Decision Guide: Which Organization Should Carry EFS Customer Traffic?

Before accepting the terms for Enterprise Frontier Safeguards (EFS) on Claude Platform, a company offering it to customers needs to know which organization will carry that traffic. These questions settle the matter.

**Does the same organization also serve your internal use of Claude?**
If so, the two uses have to be separated into different organizations. Dividing them by workspace within one organization is not sufficient. The EFS card in the Verification Portal has setup steps that can create or link the internal organization, and once linked it stays linked.

**Does your customers' traffic include protected health information (PHI)?**
Plan how to split out the PHI traffic before you accept the terms. EFS is not granted to an organization that processes PHI. The opposite answer has a cost too: confirming in the portal that an organization processes no PHI rules out HIPAA readiness for that organization.

**Do you have both a Business Associate Agreement (BAA) with Anthropic and Legacy Zero Data Retention (ZDR)?**
With both in place, use EFS in a new organization. Do not declare your current organization free of PHI, whether through the Verification Portal or by telling your account team.

**Did the portal create or link a different organization for customer use?**
Then that organization is where the rest of the setup takes place.

**Does your organization process PHI, with no other organization offered by the portal?**
Halt the setup at this point and bring the question to your account team.